**The git-redirect check in Claude Code worktree isolation**

The git-redirect check blocks a Bash or Monitor command that sends git into the main checkout while a Claude Code session is isolated in a git worktree (a separate working directory with its own branch). It acts when Claude Code can tell from the command's text that the redirect happens. The forms it covers are `git -C`, `--git-dir`, a `GIT_DIR` or `GIT_WORK_TREE` variable, and a `cd` into the main checkout before running git. PowerShell commands don't get this check.